At a game studio, a tools programmer wants Claude to click through the desktop level editor, open the web-based build dashboard, run packaging commands and tweak settings files. The first draft invents a home-made schema for each of those actions.

These are standard development operations, and Claude Platform covers them with Anthropic-schema client tools: `computer` for desktop control, `browser` for browser control, `bash` for shell commands and `text_editor` for file editing. Anthropic publishes their schemas, and the schemas are trained-in. Claude has been optimized on these exact tool signatures, so it calls them more reliably than a custom tool that does the same thing.

Swapping them in removes the schema design, while execution stays with the studio. Each Claude API response with a `tool_use` block is a request that the studio's application must carry out itself and answer with a `tool_result` block.